# Security of mirrored headers in MCP's Streamable HTTP transport

SEP-2243, a Model Context Protocol (MCP) proposal created on 2026-02-04 and now Final, copies values from the JSON-RPC request body into HTTP headers. `Mcp-Method` and `Mcp-Name` carry the operation and its target, and tool parameters annotated with the schema keyword `x-mcp-header` appear as `Mcp-Param-{Name}`. The SEP records the design as accepted, and the current specification holds the authoritative requirements. Three of the risks it discusses place duties on different parties.

**Header injection concerns the client.** If a malicious value holding control characters, especially `\r\n`, reached a header unmodified, an attacker could insert further headers or terminate the header section early. Clients MUST therefore apply the Value Encoding rules, under which control characters never appear in header values and non-ASCII values are Base64-encoded.

**Header spoofing concerns the server.** The same fact now exists in two places, and a gateway may route on the header while the server executes the body. A hostile client could exploit a gap between them in three ways: by steering a request to a less-secured region while running operations meant for a high-security one, by faking tenant identifiers to dodge rate limits, or by misrepresenting the operation to slip past security policies. Servers MUST validate that each header value matches its counterpart in the body.

**Information disclosure concerns the server developer.** Whatever is mirrored becomes visible to network intermediaries, including load balancers, proxies and logging systems. Developers SHOULD NOT put `x-mcp-header` on sensitive parameters such as passwords, API keys, tokens or PII, and they SHOULD document which parameters are exposed as headers.